**The "nuclear option" in `cwc-fix`**

The nuclear option is the last resort in Agent Battle's `cwc-fix` command, for when even `./setup.sh --restart` does not fix the problem. It stops the old stack first and clones the repository into a new directory:

```bash
./setup.sh --stop
cd ~ && git clone https://github.com/anthropics/cwc-workshops cwc-fresh
cd cwc-fresh/agent-battle
```

The participant's three environment variables are then re-exported and `./setup.sh` is run there. The command says a fresh clone has resolved at least one otherwise undiagnosable relay-registration failure, with a clean socket open, an instant 1006, and a server that never sees the message.